The `thinking` field (`Thinking` in C# and Go) should be left out when an application that ran with thinking off moves to Claude Sonnet 5.6. Adaptive thinking is always on for this model, and the types `"disabled"` and `"between_tools"` each return a 400 error at every effort level. Start at `low` effort instead, as in this Python request:

```python
import anthropic

client = anthropic.Anthropic()

response = client.messages.create(
    model="claude-sonnet-5-6",
    max_tokens=4096,
    messages=[{"role": "user", "content": "Suggest a title for this release note"}],
    output_config={"effort": "low"},
)
```